Tomás runs an internal question tool for a museum's volunteer guides. He wants replies to stick to the curators' notes that his search retrieves, and he has been writing code to trim introductory phrases off the front of each reply.

Both wishes belong in the prompt. The Claude Cookbook guide on retrieval augmented generation (July 2024), which answers questions from retrieved documents with the Python `anthropic` library and `claude-haiku-5-5`, closes its answer-generation prompt with two instructions:

```text
Please remain faithful to the underlying context, and only deviate from it if you are 100% sure that you know the answer already.
Answer the question now, and avoid providing preamble such as 'Here is the answer', etc
```

The first line asks Claude to keep to the retrieved material, and it allows a departure only when Claude is 100% sure that it already knows the answer. The second asks for the answer with no lead-in. Tomás places both lines after the question and the curators' notes.